**Q: I'm new to IT security. If old software hasn't changed in years, why would it become riskier to run?**

Anthropic's Code Modernization Playbook explains that security vulnerabilities multiply in legacy systems because those systems no longer receive patches or updates. The vendors have long since moved on to newer technologies. Each vulnerability left unpatched is, in the playbook's words, "a potential entry point for malicious actors." A second weakness adds to the first: the playbook notes that legacy systems often lack the monitoring and security controls that modern architectures provide by default. It treats these security risks together with rising technical debt as a single trend, one of three that it says block digital transformation.